**Q: Our plugin is small, but it lives in a big monorepo. Is there a size cap for the Claude plugin directory, and does it count only the plugin?**

The whole repository counts. Validation in the developer portal stops with **Repository too large to validate** unless all of these hold:

- The repository is under 50 MiB as GitHub archives it.
- It is under 256 MiB unpacked.
- It has fewer than 10,000 files and folders.
- Every file in the plugin folder, the one containing `.claude-plugin/plugin.json`, is under 5 MiB.

Tighter limits apply separately to the plugin folder: at most 512 files, and under 256 KiB for every file that isn't an image or font. Missing those doesn't stop validation. The version is held instead, and an Anthropic reviewer reads it before it can go live.